A customer of Tomasz's writing tool says she already submitted her identity check, yet his dashboard still shows her as limited instead of under review. Tomasz wants to know how the label is chosen.

His dashboard displays `enforcement_status` from the Claude API's beta user profile object, `BetaUserProfile`. Anthropic sets it by the first rule that applies:

1. `banned` while any open enforcement action is a `ban`.
2. `pending` while a restriction that an identity check can clear is open, the end user has submitted that check, Anthropic's review hasn't ended, and no open action's `reason` is `account_compromise`.
3. `restricted` while any action is open.
4. `unrestricted` while none is.

One explanation for her case is an open action with the reason `account_compromise`, which rules out `pending`. Tomasz can check `enforcement_actions`. The status is absent under `user-profiles-2026-09-04` and earlier beta headers.